**Q: Higher ipSAE in Binder Gauntlet means tighter binding, yes?**

No. ipSAE is an interface-confidence score, so the Binder Gauntlet screen measures structure-predictor confidence, not affinity. In the PD-L1 back-test, recognised binders scored 0.64–0.84 on the mean of ESMFold2 fast, ESMFold2 full and Protenix, and the value did not track binding strength. The engineered PD-1 is reported to bind thousands of times tighter than natural PD-1, yet it scored 0.84 against 0.83. Avelumab, the one marketed antibody the screen recognised, scored 0.83. BMS-936559, the antibody that did not go beyond early-phase trials, scored 0.64–0.68.